**We're swapping out our SCIM directory next month. The groups will have the same people, so our Claude Code group configurations should follow along, shouldn't they?**

They won't. When you replace the SCIM directory that syncs groups from your identity provider, the configurations for its groups don't carry over to the new directory's groups. This is a current limitation of Claude Code server-managed settings, where group configurations are an Enterprise plan feature. Plan to add them again: in **Organization settings > Claude Code > Managed settings** on claude.ai, click **Add configuration**, pick the new group, choose a starting point, then edit and save. A member of several groups receives only the highest-ranked configuration, so drag the new ones into order as well.